# Two ways to let others change a Claude Code artifact

Artifacts are live pages that Claude Code publishes to claude.ai. On Team and Enterprise plans, two routes give other people the ability to change one.

**The Editor role** applies to one artifact. Open its share dialog, add a person, and select **Editor**. That person then gives Claude the artifact's URL or attaches it from `/artifacts`. Claude pulls the current content and republishes it with their changes, and everyone with the page open sees each update live.

**A shared folder** ties access to the folder. Move the artifact into a folder that you own or are an editor of, using the Artifacts page at claude.ai/artifacts. That page is available if you can use claude.ai chat. After the move, everyone with access to the folder can open the artifact, while the folder's owner and editors can change it.

| | Editor role | Shared folder |
| :- | :- | :- |
| Set up in | The artifact's share dialog | The Artifacts page |
| Who can change it | The people you add as **Editor** | The folder's owner and editors |

Revisions keep the address stable. Whether you ask Claude to revise the page or a long-running task republishes as it progresses, Claude publishes to the same URL.

For a page with several views, such as tabs or sections, ask Claude for a link to each view. Every such link is the artifact's link followed by an anchor, for example `#overview`, and it points collaborators directly to that view.